**Q: Skeptical. How can Claude Opus 5.6 finish sooner if Anthropic's slow-command reminder doesn't let it drop any tests?**

Through concurrency and shorter scripts. The reminder, a system message your application sends after a command exceeds 15 seconds (at most once per minute), includes these instructions:

```text
Still run every test and check you normally would, just as often, including the slow ones. Split slow commands, such as test suites, into parts that don't depend on each other and run them at the same time in one tool call. When you write a script to check or measure something, make it finish in about a minute, unless you need a longer run to get a reliable answer. Don't save time in a way that could overload the computer, damage the user's project, or make the results less reliable.
```

Independent parts of a suite run together in a single tool call, and checking scripts aim for roughly a minute unless reliability needs longer. Coverage and frequency stay the same, and shortcuts that risk the machine, the project, or the results are ruled out.